**Q: Platform engineer here. We script our infrastructure setup and I'd rather not hand someone a runbook of Console clicks for the KMS key. Options?**

Use the Admin API. On Claude Platform, the Claude side of customer-managed encryption key (CMEK) setup, meaning adding your AWS KMS key and attaching it to a workspace, can be scripted through the Admin API as an alternative to the Claude Console.

You still create the key and its key policy in AWS KMS first, and you need the key's ARN. Review the attach step in your script with care. Attaching a key to a workspace can't be undone: the key can't be removed or replaced afterward, and deleting it leaves data that Anthropic can't recover.